Priya has just taken over a platform team, and nobody can tell her which workload identity federation rules exist in the company's Claude organization. The previous owner kept a spreadsheet, and it stopped being updated months ago.

The Claude API can answer the question directly. List Federation Rules, part of the beta organization API, returns the federation rules in your organization through `GET /v1/organizations/federation_rules`. Priya needs an OAuth access token with the `org:admin` scope, since the endpoint does not accept Admin API keys.

```bash
curl https://api.anthropic.com/v1/organizations/federation_rules \
    -H 'anthropic-version: 2026-10-21' \
    -H "Authorization: Bearer $ORG_ADMIN_TOKEN"
```

The rules arrive in the response's `data` array, 20 per page by default. Archived rules are missing from that list unless she adds `include_archived=true` to the query string.